A database-minded maintainer of Anthropic's healthcare plugin has two cleanups in mind for the contracts engine's SQLite schema: fixing a view and removing a column. He asks which of them will disturb people who already have data.

The two differ sharply. The documents server, the engine's local MCP server, drops and recreates views and triggers on every open, so an edit to either reaches existing databases automatically. Dropping a column is a breaking change: it needs a `SCHEMA_VERSION` bump and forces every user to delete their database.

For either kind of change, the contracts `verify` skill in anthropics/healthcare says to open the real database read-only afterwards and check that this value did not move:

```sql
PRAGMA user_version
```

The real database is `~/.claude/data/healthcare/documents/data.sqlite`.